**Q: Can someone give me a plain curl command for pulling a file down from api.anthropic.com? I'm not sure where the key goes.**

Send the API key as a bearer token in the `Authorization` header. This calls the Download File endpoint of the Claude API's beta Files API:

```bash
curl https://api.anthropic.com/v1/files/$FILE_ID/content \
    -H 'anthropic-version: 2026-10-21' \
    -H "Authorization: Bearer $ANTHROPIC_API_KEY"
```

Set `FILE_ID` to the ID of the File and `ANTHROPIC_API_KEY` to your key before running it. The request is a GET to `/v1/files/{file_id}/content`. This form is for the Claude API host itself; Claude Platform on AWS, Google Cloud (Anthropic managed) and Microsoft Foundry use different base URLs and credentials.